Upgrading the Anthropic Terraform provider can mean editing your configuration. Beta status is one cause, because resource types and arguments are still open to change. Version numbers don't fully warn of it either: Semantic Versioning 2.0.0 is followed in general, yet a minor version can carry some backward-incompatible changes. To keep the timing of each upgrade in your hands, commit the Terraform lock file.